Adding 1,284,500 uncached input tokens, 215,300 cache creation tokens, 3,200,000 cache read tokens and 891,000 output tokens gives 5,590,800, the `total_tokens` value in an example usage row from Claude Platform's beta Usage and Cost Analytics API. Those parts are named `uncached_input_tokens`, `cache_creation` (holding `ephemeral_5m_input_tokens` and `ephemeral_1h_input_tokens`), `cache_read_input_tokens` and `output_tokens`. The same row reports `requests` and `server_tool_use.web_search_requests`, and all of these fields sit in the row's `usage` object.